A restaurant group's agent does one small job: it turns a chef's notes into the daily specials card. Someone proposes enabling dynamic workflows "in case it helps," and the developer wants a reason to say yes or no.

The reason to say no is token use. In Claude Managed Agents (beta), a workflow run spreads work with many pieces, such as hundreds of documents, across agents, and every agent in that run uses tokens. Runs should be kept to tasks that need them, and simple agents should have workflows left off. A specials card has nothing to spread out.

If the agent uses the `multiagent_20261001` type, workflows are enabled by default, so off has to be stated:

```
workflows: {"type": "disabled"}
```

Should the group later build an agent that processes hundreds of supplier invoices, that agent could have workflows on, paired with a `system` prompt line limiting runs to large batches.